Attaching a Claude Tag Bundle to a project, or to an entire Enterprise Grid, leaves the Claude Tag API (beta, Claude Enterprise only) with one permitted change to its contents: deleting credentials. Other edits to instructions, repositories, plugins, credentials, or domain entries fail with `400` and `bundle_attachment_not_supported`. The offending attachment can be hard to spot. Bundle targets, the records linking a Bundle to a Slack channel or workspace, don't exist for most unsupported attachments, so listing them might reveal nothing.